A developer on a social media scheduling tool lost his local copy of a token and wrote a quick script to fetch it back from where he had stored it on Claude Platform on AWS. The call succeeded, but the token was nowhere in the response, and he suspected a missing permission.

The permissions were fine. Credentials live in a vault, and reading them maps to the AWS IAM action `aws-external-anthropic:GetVault`, which authorizes:

```text
GET /v1/vaults/{id}/credentials
GET /v1/vaults/{id}/credentials/{id}
```

Secret fields on a vault credential are write-only, and `GetVault` never returns them. His script can therefore read which credentials a vault holds, but a vault does not work as a lookup for a lost secret. If he obtains a replacement token, writing it to the credential falls under `UpdateVault`.